**What subjects are off limits for smart report questions?**

Before writing questions for a smart report on a Claude Enterprise plan, check whether they touch someone's personal life, political or religious views, or health and medical matters. Check also for sentiment about people, union activity, protected characteristics, and harassment, whistleblower, or legal matters. Those seven categories make up the restricted topics list in Claude smart reports. Two always-on guardrails attach to the list: one blocks custom questions on these subjects, and the other withholds summaries for sessions Claude identifies as involving them.